`/v1/messages` is the endpoint that the data handling terms for Claude's async tools cover. They apply when a request uses the wait tool, which a supported model such as Claude Opus 5 calls when it has nothing else to do until a result arrives, or when it has `status: "running"` tool results, which leave a call open. Under those terms, async tools are eligible for zero data retention, with restrictions for Covered Models and not on a message thread. They are not eligible for HIPAA.